Marcus leads a data science team and wants one of his groups to get an additional role. His Terraform configuration already shows which roles the group holds, so he asks whether he can just add one more entry to that list in code.

He cannot do it there. The list is the `role_ids` attribute of the `anthropic_rbac_group` data source in the Anthropic Terraform provider (`anthropics/anthropic`, public beta). It is a List of String holding the IDs of the RBAC (role-based access control) Roles attached to the RBAC Group. According to the provider's schema, role attachment is managed in the admin settings and is read-only on this API.

For Marcus, this splits the job in two. Attaching the new role to the group is done in the admin settings. Terraform's part is reading: `role_ids` reports which RBAC Role IDs the group has attached.